`REVIEW.md` is a freeform Markdown file of review instructions for Code Review, the Claude Code feature that reviews pull requests. What is written in it changes what a review finds and what it reports, for example which findings count as Important or which paths are skipped. The file does not change the format of the review.